**What a classifier refusal costs on Claude Platform**

An empty or truncated answer from the Claude API can still use up resources. Safety classifiers, the checks that run on requests and responses, may decline a request. The API then returns a refusal: HTTP status 200, with `stop_reason` set to `refusal`. On the models that support them, classifier refusals are always on in both the Messages API and Managed Agents. Their status is available or beta depending on the API, and they cover select models only. Any capacity plan for those models therefore has to allow for three kinds of cost.

*Money.* Timing matters for billing. A refusal that arrives partway through the response is billed. A refusal that arrives before any output is not automatically free, because some refusal categories are billed at that point too.

*Throughput.* Rate limits follow a simpler rule than billing does. Every refused request counts against them, including the refusals that carry no charge. A workload that draws many unbilled refusals still consumes its rate limit allowance.

*Lost work.* Fallback means sending the same request to another model, which has its own safeguards and can usually answer. That second model usually can't read the first model's thinking, the reasoning it produced earlier. An application shouldn't assume that this reasoning carries over when the request changes hands. The fallback model might also be less capable than the first one, and any partial output from the refused response should be discarded.

| Resource | Refusal before any output | Refusal partway through |
| --- | --- | --- |
| Billing | Billed in some categories | Billed |
| Rate limits | Counts | Counts |